**Q: Claude in Chrome won't access a site I need for work. I'm on my company's Team plan. What gives?**

Your organization may have restricted access to that site. On Team and Enterprise plans, admins can set additional controls for Claude in Chrome: an allowlist limits Claude to approved sites only, and a blocklist keeps Claude away from specific sites regardless of the permissions a user grants.

The site could be missing from your organization's allowlist or included on its blocklist. Contact your admin for more information, since these controls are configured at the organization level.